**How often do people attach files?**

A marketing operations analyst is writing tips for colleagues who use Claude in PowerPoint. He wants to know whether they mostly attach pictures or documents, and how much data they send. His survey got four replies.

His company is a Claude Enterprise organization that exports Office agents traces to a custom OpenTelemetry collector. The `agent.query` span, emitted once per user turn, summarizes that turn's attachments:

| Attribute | Meaning |
| --- | --- |
| `file.upload.count` | Files attached to the turn |
| `file.upload.total_bytes` | Total bytes uploaded |
| `file.upload.image_count` | Image attachments |
| `file.upload.document_count` | Document attachments |
| `file.upload.other_count` | Other attachments |

He filters on `agent.surface` equal to `slide` and sums the image and document counts. The five attributes are populated only for Claude account sign-ins. Amazon Bedrock, Google Vertex AI and gateway deployments omit them, because file upload is a Claude platform feature.